**My team is a mix. Some of us run Haiku 4.5 or Sonnet 4.6, one person is on Opus 4.6, and a few use Sonnet 5 or Haiku 5.5. Which advisors can each of us pick in Claude Code?**

The advisor is the second model Claude consults during a task, and Claude Code has deprecated it. For your main models, these advisors are accepted:

| Main model | Accepted advisors |
| - | - |
| Haiku 4.5 or Sonnet 4.6 | Fable, Opus, Sonnet, Haiku 5.5 |
| Opus 4.6 | Fable, Opus, Sonnet 5 or later, Haiku 5.5 |
| Sonnet 5 or Haiku 5.5 | Fable, Opus 4.7 or later, Sonnet 5 or later, Haiku 5.5 |

Opus 4.6 therefore can't advise Sonnet 5 or Haiku 5.5. Fable models need Fable access, and Haiku 5.5 in either role needs Claude Code v2.1.293 or later.